An automation engineer is building a step that creates a document in Zoom and then hands colleagues a way to open it. She needs to know what comes back from the creation call and how far she can rely on it.

According to the zoom-mcp skill in the partner-built Zoom plugin (Anthropic's knowledge-work-plugins repository), successful `create_file_with_content` calls return two fields, which the skill lists as its verified result shape:

- `file_id`
- `file_link`

The skill adds a caution about MCP clients, the applications through which the tool is called. They can be expected to expose at least the created file ID, and in practice often a direct Docs link. Since the link is only often present, the instruction is: "Always parse the actual response you receive from the MCP client." The engineer checks each response for a link before passing one along.